**Q: Looking for the S&P Global connector in Claude and can't find anything with that name. Where is it?**

Look for "S&P - Deterministic Retrieval". That is how the S&P Global connector is listed in Claude, and you have to enable it before Claude can pull data through it. With the connector on, Claude can retrieve a borrower's filings, several years of financials, and peer spreads for a credit review. In a Claude Cowork conversation, a request like this uses it:

```
Pull three years of financials and peer spreads from S&P Global
```

Claude can then combine that data with your underwriting workbook to show where the borrower's ratios trip your policy thresholds.